Full screen mode on mobile makes an MCP App, an interactive interface in a Claude conversation, fill the whole screen, with Claude's chat input and navigation bar overlaid on top of it. Critical UI therefore has to stay inside the safe area, the region those elements don't obscure. The app should take the full viewport width, and it should support portrait and landscape orientation where doing so makes sense.